**Adding, viewing and deleting videos in a Zoom channel**

When an integration adds videos to a Zoom Video Management channel, the granular OAuth scope listed for it is `video_mgmt:write:channel_videos`. Retrieving the list of a channel's videos uses `video_mgmt:read:list_channel_videos`, and deleting them uses `video_mgmt:delete:channel_videos`. All three come in an `:admin` version as well. The endpoints carrying these scopes are Add channel videos, List channel videos and Delete channel videos, from the Videos table of the Zoom plugin's OAuth scopes reference in anthropics/knowledge-work-plugins.